**Ready-made `bash`, `read`, `write`, `edit`, `glob` and `grep`**

You do not need to implement the shell and file tools yourself when running Claude Managed Agents (beta) sessions on a self-hosted worker. The SDKs ship implementations of `bash`, `read`, `write`, `edit`, `glob` and `grep`, and one call returns them all once you supply an `AgentToolContext`, the execution context for tool calls. In Go the call is `agenttoolset.BetaAgentToolset20260401(env)`, and in TypeScript it is `betaAgentToolset20260401(ctx)`. Python code imports `beta_agent_toolset_20260401` from `anthropic.lib.tools.agent_toolset` and calls `beta_agent_toolset_20260401(env)`.